**How do I delete my Claude account, and can I get it back later if I change my mind?**

To delete it, go to Settings > Account, click "Delete Account," and follow the prompts. There is no getting it back: deleting a Claude account is permanent, and you will no longer have access to your saved chats. If any of that data matters to you, export it before you delete.

Some accounts show "Contact support" in place of the delete button. In that case, reach out to the Support team for help with the deletion. If you're deleting because you are moving to a new email address, cancel your subscription and have your phone number unlinked first.